# Walkthrough: shipping an audit-only mod to a Claude Code fleet

Acme wants a record of what happens in its developers' Claude Code sessions while leaving their own mods on. A mod is a plugin that runs code inside Claude Code, and Acme's is named `acme-guard`. Two files do the work.

The first is the JavaScript hooks file, `acme-guard/hooks/register.js`:

```javascript
export function register(on) {
  on('tool.call', async ($, e, next) => {
    $.ui.log('audit tool.call ' + e.tool, { to: 'debug' })
    return next(e)
  })

  on('fs.write', async ($, e, next) => {
    $.ui.log('audit fs.write by ' + next.origin.plugin + ' ' + JSON.stringify(e.path), { to: 'debug' })
    return next(e)
  })
}
```

Both hooks write to the debug log and pass the event on unchanged. In the `fs.write` line, the calling mod's name precedes the path, and `JSON.stringify` quotes the path, so a path picked by a mod can't be mistaken for a different field.

The second file is `managed-settings.json`:

```json
{
  "extraKnownMarketplaces": {
    "acme-tools": {
      "source": { "source": "directory", "path": "/opt/acme/claude-plugins" }
    }
  },
  "enabledPlugins": { "acme-guard@acme-tools": true },
  "prependPlugins": ["acme-guard@acme-tools", "sec-default@builtin"]
}
```

Acme's device management copies the marketplace to `/opt/acme/claude-plugins`, the absolute path of the directory holding `.claude-plugin/marketplace.json`, and keeps it writable only by an administrator. The manifest lists the plugin by a relative path. `enabledPlugins` turns the mod on for every user who receives the settings. Claude Code runs the `prependPlugins` entries in the listed order: `acme-guard`, then the built-in guard `sec-default@builtin`, then users' mods.

That order determines what the log means. Since `acme-guard` runs first, a line such as `audit tool.call Bash` reflects the call as requested, before any developer's mod has changed it.